**Why do people have Claude keep a `tests.json` file on long projects? The test runner already prints results.**

The file is a lasting, structured record for tasks that span several context windows. The practice has two parts: ask Claude to create tests before it starts the work, and have it keep track of them in a structured format such as `tests.json`. Together these give Claude a better long-term ability to iterate as the task moves from one window to the next.

It also helps to remind Claude that the tests matter and to give the reason. This sentence in the prompt does both:

```text
It is unacceptable to remove or edit tests because this could lead to missing or buggy functionality.
```